A script that builds a results page in addition to `report.html` may find that it cannot compute the cost for one version of a Claude app tried during an eval hillclimb (a sequence of eval-scored changes). Falling back to `$0` is not allowed in that situation. The failure is stated in plain words instead, and the entry written on the page is "not measured".